**I'm swamped this semester. Can the claude-for-legal Law Student Plugin just write my outlines and briefs so I have model answers to study from?**

It won't. The law-student README in Anthropic's claude-for-legal repository says, "Every output is a study scaffold, not a model answer." The plugin structures your thinking, drills you Socratically, and flags what you got wrong. It does not write the outline, the brief, or the essay for you, because, in the README's words, "that would defeat the purpose." Citations that appear in its study materials are tagged for verification, so you are expected to check them yourself.